**Limiting headers to one plugin's download**

To send authentication headers with a single plugin's archive download and no other, place them on that plugin's entry in the Claude Code marketplace catalog, `marketplace.json` (v2.1.238 or later). The same placement limits when a header-generating command executes: Claude Code runs an entry's `headersHelper` solely when someone installs or updates that plugin on its own. Here only `my-plugin` receives the command's headers:

```json
{
  "name": "my-plugin",
  "strict": false,
  "source": {
    "source": "archive",
    "url": "https://registry.example.com/plugins/my-plugin-2.1.0.zip"
  },
  "headersHelper": "/opt/bin/mint-registry-token.sh"
}
```